The ticket says "bump model, ten minutes." It concerns a funeral home's agent that types service details into a desktop program over the Claude API, using the earlier computer use tool `computer_20251124`. The target is Claude Opus 5.5.

The estimate is too low. On the Claude API and Google Cloud, Claude Opus 5.5 returns a 400 for `computer_20251124` (Amazon Bedrock still accepts it), so the agent must move to the computer toolset. That breaking change has two parts:

- **Request:** send `{"type": "computer_toolset_20260801"}`, with no `name`, display dimensions or beta header.
- **Agent loop:** read the action from the `tool_use` block's `name` instead of `input.action`, expect several calls per turn, and echo `"toolset_name": "computer"` in every `tool_result`.

Claude Opus 5 accepts both forms, so the developer can test the rewrite there before switching models.